A chart with one series already has that series identified, because the title names it, so a legend is left off. Once a second series appears, a legend is called for. That is the default on legends in the graphing skill of Anthropic's claude-tag-data-viz plugin, which has Claude compose charts from tabular data as PNG, SVG, or self-contained interactive HTML.